**Why Okta sign-in from Claude Desktop needs a fixed port**

Okta accepts a redirect URI only when it matches the registered one exactly, and the port counts as part of that match. An administrator setting up Okta single sign-on between Claude Desktop and an LLM gateway therefore picks one port in advance. With `53180` as the example, the registered URI is `http://127.0.0.1:53180/callback`. The second redirect URI, the one for Claude Code in the terminal, reuses that port number. The registration that holds the callback URI is an Okta Admin Console application of type **Native**, with the **Authorization Code** and **Refresh Token** grant types enabled.